**I assumed a router like Ramp Router just sends everything to the most capable model it has. Is that how it works?**

No. According to its Claude Marketplace listing, Ramp Router routes each request to models that meet the performance the task needs, at the right cost. The listing calls this "Route by task": requests go to models that satisfy the business's performance requirements, and the aim is that the business does not pay for more capability than the work needs. Sending every request to the strongest available model would run against that goal. Ramp Router is an AI router powered by Claude that gives businesses access to leading AI models through one endpoint, and this task-based routing is one of the main features its listing describes.